**Q: I'm new to Claude Managed Agents. If my agent remembers something wrong, can I go in and fix it, or is its memory a black box?**

You can fix it directly. Persistent memory lives in a memory store, a beta feature that holds text documents across sessions. Each document is called a memory and is identified by a path, for example `/formatting_standards.md`. You can view and edit any memory yourself, either through the API or in the Claude Console.

That direct access supports three kinds of work: tuning what the agent remembers (such as correcting your wrong entry), importing content into a store, and exporting content out of it.